**Nested repositories eating the clock**

Olu maintains a plugin catalog for a robotics lab. The repository pulls in several heavy git submodules full of simulation assets that no plugin uses. Some lab members add it without trouble, while others get `Git clone timed out after 120s`.

The Claude Code version is the thing to check. The repository is a plugin marketplace, a catalog Claude Code installs plugins from, and its clone gets 120 seconds by default. On v2.1.295 and later, Claude Code fetches only the submodules that hold plugin files. Earlier versions fetch every submodule, and that step alone can use up the full 120 seconds.

For a timeout caused by large submodules, the fix is to update Claude Code. Olu asks anyone running a version before v2.1.295 to update and then add the marketplace again.